**Organization Accounts (Red Team Access, Cyber Verification Program)**

Organization Accounts is one of the security requirements that Anthropic sets for customers holding Red Team Access in the Cyber Verification Program (CVP). It governs which accounts Approved Users, the people who personally perform or directly supervise the work the grant was approved for, may sign in with. Each of them must use an account on the customer's own domain. Personal accounts and webmail accounts are not permitted.